**Claude connector dashboard: can it tell me whether usage is growing?**

Yes. The observability dashboard that Anthropic announced on June 8, 2026, for connectors published in Claude's directory lets owners track adoption over time. It reports three measures for this: active users, total tool calls, and directory rank, meaning the connector's position in the directory. Because these are shown over time, an owner can follow a trend instead of reading a single snapshot, for example by checking whether active users and total tool calls are rising together. The dashboard was released in public beta and appears in Claude under Directory in Organization settings.